**Q: Our Claude Enterprise MCP tunnel install is called `tunnel-east` and is synced by Argo CD. The CA replacement commands all say `mcp-tunnel` and assume Helm. What do I change?**

Put `tunnel-east` wherever `mcp-tunnel` appears as the install name, in every step and command of the certificate authority (CA) replacement, including related procedures it sends you to.

Unless a step says otherwise, the Helm commands assume `values.yaml` and the name `mcp-tunnel`, and the Docker Compose commands run in the install's deployment directory. Argo CD installs, along with `kubectl apply` and Kustomize installs, follow the Helm instructions wherever there are none specific to the tool. Some steps do differ: to run setup when replacing a setup-created CA, Argo CD users start a manual sync instead of running `helm upgrade`.